A fleet-maintenance scheduler belongs to an organization already set up with customer-managed encryption keys. Its developer is moving to Claude Fable 5.2 and wants each `create_work_order` call to arrive with well-formed fields.

The usual options are closed here. With customer-managed encryption keys, Claude Fable 5.2 offers neither strict tool use (`strict: true`, which makes a call match the tool's schema) nor JSON outputs. Forcing the tool isn't possible either, since `{type: "any"}` and `{type: "tool", ...}` return a 400 error on this model. The working pattern has three parts. Set `tool_choice` to `{type: "auto"}`. Give an explicit instruction that names `create_work_order`. Leave out `strict`, and have the scheduler's own code validate the tool input before it writes a work order.